**`stop_reason`: "tool_use" and "end_turn"**

`stop_reason` on a Claude API response drives the tool loop in the Claude Cookbook customer service agent recipe (April 3, 2024, Python, model set to `claude-opus-5-5`). The value `"tool_use"` means that Claude wants a tool run, so the code keeps looping while it sees that value:

```python
while response.stop_reason == "tool_use":
```

In the recipe's sample output, the response holding the final answer has the `stop_reason` `"end_turn"`.